To make review ratings easy to parse, a hotel-feedback analyzer seeds the model's answer with the word "Rating:" and lets Claude finish the line. The trick worked on Claude Haiku 4.5:

```json
"messages": [
  { "role": "user", "content": "..." },
  { "role": "assistant", "content": "Rating:" }
]
```

This is an assistant prefill, a final assistant turn in `messages` that the model continues. Claude Haiku 4.5 accepts one when thinking is off. The developer, seeing a 400 error on Claude Haiku 5.5, guesses that thinking is the obstacle and sends `thinking: {"type": "disabled"}`. The error remains, because Claude Haiku 5.5 rejects a prefill even with thinking turned off.

Her Messages API requests have to end `messages` with a user turn. Because this prefill existed to control output format, structured outputs replace it, or a tool with enum fields if the ratings are fixed categories.